**The computer toolset's tool-use blocks in the Claude Messages API**

The reference for Anthropic's Claude Messages API (`POST /v1/messages`) describes a call to a computer action as a tool-use block, an object that names the action and carries its input. The type that covers all such calls is `ComputerToolUseBlock`, a union of 17 block types with one member for each action. Those actions are `key`, `hold_key`, `type`, `cursor_position`, `mouse_move`, `left_mouse_down`, `left_mouse_up`, `left_click`, `left_click_drag`, `right_click`, `middle_click`, `double_click`, `triple_click`, `scroll`, `wait`, `screenshot` and `zoom`.

Members such as `ComputerScreenshotToolUseBlock` and `ComputerScrollToolUseBlock` are built on the same six fields. The `type` is `"tool_use"`. The `id` is a string that matches `^[a-zA-Z0-9_-]+$`, so it consists of letters, digits, underscores and hyphens. The `name` states the action, for example `"screenshot"` or `"scroll"`, and `toolset_name` is `"computer"`. The `input` is specific to the action. The remaining field, `caller`, has the type `ToolUseCaller` and records which party invoked the call. That party is either the model directly or a server tool acting on the model's behalf.

The screenshot action shows how the type names fit together. Its block is `ComputerScreenshotToolUseBlock`, its input is `ComputerScreenshotInput`, and what it does is take a screenshot of the screen. A third type, `ComputerScreenshotConfig`, holds the config overrides for `screenshot`. The scroll action follows the same naming, with `ComputerScrollConfig` holding the overrides for `scroll`.